**Am I right that the `claude plugin eval` example compares a run using the plugin against one that doesn't use it?**

You are. In the claude.com changelog entry for `claude plugin eval`, the example is a terminal running the command, and one case appears with two scores: 1.00 with the plugin and 0.33 without it. Those numbers belong to that single illustrated case. The command itself runs a plugin's eval suite against Claude Code and returns scored, reproducible results as JSON and an HTML report, and the example puts the with-plugin and without-plugin scores for the same case together.